`default_config` on the Claude Managed Agents `agent_toolset_20260401`, the prebuilt toolset, can turn every tool off by default with `"enabled": false`. Entries in `configs` then opt in individual tools by name. This `tools` array enables only `bash` and `read` and sets `auto`, where the server evaluates each call, as the default permission policy:

```json
{
  "tools": [
    {
      "type": "agent_toolset_20260401",
      "default_config": { "enabled": false, "permission_policy": { "type": "auto" } },
      "configs": [
        { "name": "bash", "enabled": true },
        { "name": "read", "enabled": true }
      ]
    }
  ]
}
```